The `build-guide` skill in the legal-clinic plugin (anthropics/claude-for-legal) shows supervising attorneys generic intake defaults, which are starting topics for a new-client interview. The Family defaults cover relationship, issue, children, safety, orders and hearings. The Consumer defaults cover debt type, contacts, documentation, filings and deadlines. Defaults are given for four practice areas: Immigration, Housing, Family and Consumer. For any area outside those four, Claude is told to ask the supervisor to describe the intake from scratch.